**`client.beta.sessions.resources.update` (Ruby SDK, Claude Managed Agents)**

`client.beta.sessions.resources.update` rotates the authorization token of a GitHub repository mounted on a Managed Agents session. It takes the resource ID positionally, followed by the keywords `session_id:` and `authorization_token:`. The resource ID comes from `client.beta.sessions.resources.list`; the example picks the first listed entry as the repository.

```ruby
listed = client.beta.sessions.resources.list(session.id)
repo_resource_id = listed.data.first.id

client.beta.sessions.resources.update(
  repo_resource_id,
  session_id: session.id,
  authorization_token: "ghp_your_new_github_token"
)
```